Marcus, a product manager at a biotechnology company, keeps seeing his feature requests postponed because engineers must first deal with old code. A friend who manages products at a bank has the same complaint. They wonder whether their two fields have it worse than most.

A Protiviti survey cited in Anthropic's Code Modernization Playbook suggests that they do. In that survey, 82% of biotechnology organizations and 78% of financial services organizations cited technical debt as a blocker to new feature development. The playbook sets these industry figures beside the survey's general finding, that nearly 70% of organizations cite technical debt as a primary inhibitor on their ability to innovate, and calls the industry numbers "much more stark." Marcus's sector has the higher share at 82%, with his friend's at 78%.